**We want Claude Tag to call S3 and Lambda. Do I paste our AWS key in as a Bearer token?**

Pick the **AWS SigV4** credential type instead. In a Claude Tag custom connector, that type is for AWS service APIs on `amazonaws.com` endpoints that require Signature Version 4 signing, which includes services such as S3, Lambda, and DynamoDB. Bearer only sends a key or token in an `Authorization: Bearer <token>` header.

The `amazonaws.com` condition matters. Requests to an API Gateway custom domain, or to a non-AWS API that happens to use Signature Version 4, can't be signed with this type. Some `amazonaws.com` hostname forms are unsupported too, such as `ec2.amazonaws.com` with no region.